A spreadsheet analysis product lets Claude run code on customer data and pull figures from an MCP server. The developer is building a per-customer consumption dashboard and needs token numbers for these requests, but the advance check with `messages/count_tokens` rejects them.

The numbers come from the Messages API response instead. Claude's token counting endpoint returns an `invalid_request_error` for the MCP connector and for server tools such as code execution, web search, web fetch and tool search; the advisor tool is the only server tool it supports. For requests that use server tools or MCP servers, the Messages API reports the tokens used in the `usage` object of its response. The dashboard can record `usage` each time a message is created. The figure arrives after the request has run, so it describes actual consumption and cannot act as a check before sending.